**Q: If I choose "No drop" for quality, I assume riskier ideas like lower effort never even get tested on my Claude app?**

"No drop" filters what is kept, not what is tested. In `/claude-api latency-optimize` it is the default quality limit: every change that fits gets tested, and only those scoring at least as well as today on your eval are kept, allowing for normal run-to-run noise. The other level, "Allow a quality drop", also keeps faster changes that score lower, as a smaller model or lower effort might. Both levels depend on having an eval. Without one, the question is skipped and results are labeled "quality not checked".